A lower rate of successfully completed tasks and behavior that is harder to predict are costs attached to one of the two architectures for applications on the Claude API. The comparison point is the workflow, a series of Claude calls defined in advance. The approach that falls behind it on both counts is the one where Claude is handed basic tools and formulates the plan itself: the agent.